Two minutes of structured capture is the target for recording a new event on a litigation matter, and the entry is meant to avoid drifting into freeform notes. The idea behind the low cost is that a portfolio of matters loses its usefulness once it falls out of date. This is the purpose set out for `matter-update`, a skill in the litigation-legal plugin of the GitHub repository anthropics/claude-for-legal.